**Logs show a Claude API streaming failure with HTTP status 200. Is the SDK broken? A failure should have a 4xx or 5xx.**

That is expected. An error event is an error sent inside a stream, and its HTTP status is the stream's own 200 or is missing. For that reason it never matches a status-specific class, such as the 429 or 529 class, and never matches an error code's class.

Catch the general class for your SDK: `APIStatusError` in Python and Ruby, `APIError` in TypeScript, `AnthropicSseException` in C#, `SseException` in Java, and `APIStatusException` in PHP. Go uses `errors.As(stream.Err(), &apierr)` with a `*anthropic.Error` variable, and Rust matches `StreamError::Event(error)`. Then branch on the error's `type` (C#: `Type`; Go: `Type()`; Java: `type()`; PHP: `getType()`; Rust: `error_type()`) to tell the events apart.